# Walkthrough: investigating a slowdown with Claude Tag

Claude Tag is Claude working inside Slack channels for Team and Enterprise organizations on Anthropic's first-party service. This walkthrough follows one investigation in a channel named `#platform-eng`.

Dana reports that checkout has felt slow all morning. Leo replies with a request:

```text
@Claude can you investigate? Compare latency against this morning's deploy and find what's causing it.
```

Claude answers in the thread with its plan, then posts a checklist as it proceeds:

```text
Done: Pulled p99 latency from Datadog
Done: Diffed deploy 4f2c1 against main
Done: Reproduced the slow query locally
In progress: Opening a pull request with the fix…
```

Dana, Leo and the rest of the channel can follow along, because the entire exchange stays visible there.

**What made those steps reachable.** Claude's access to systems such as repositories, ticketing systems, data warehouses and custom tools comes from Claude Tag connectors, plugins and skills. An Owner or a Claude Tag admin sets these up for one channel, one workspace or all of Slack.

**Who was charged.** Leo made the request in a channel, so the usage is billed to the organization's usage balance rather than to him. The charge falls under the spend limit, a cap that an Owner sets.

**What else fits this pattern.** The same handoff covers other jobs. A teammate can ask Claude to reproduce a bug and open a pull request, write up a decision thread as a doc, or pull together where a project stands.